**The outbound network model of a Claude Code self-hosted environment**

A self-hosted environment runs Claude Code cloud sessions on runners that you deploy inside your own network. The feature is in public beta on Team and Enterprise plans. The runner and the session children it spawns open outbound connections, so network design is largely a matter of deciding which destinations are reachable. Limit session-container egress to the hosts in the network requirements, plus the specific internal services that sessions must reach. Behind a self-hosted Agent Proxy, tighten it further to the runner egress rule.

Without such a proxy, two destinations are required. The first is `api.anthropic.com` on port 443, over HTTPS, with WSS for Anthropic-managed git. This one host carries the runner control plane and session streaming, model inference, feature flags, product analytics, JWKS key fetches, and commit signing. It also carries Anthropic-managed git when `--use-anthropic-git-proxy` is set.

The second is every git host that the runner's sessions clone from or push to, such as `github.com` or a GitHub Enterprise host, on port 443 or 22. A runner with `--use-anthropic-git-proxy` sends its `github.com` git traffic through `api.anthropic.com` and can drop the `github.com` path, unless you set `--push-outcome-on-release` or push from a `post-session` hook.

Organizations with IP allowlisting enabled have a separate task. Before starting runners and session containers, add their public egress addresses to the allowlist. On-demand runners add the orchestrator host's address to that list, and a self-hosted Agent Proxy adds the proxy's outbound address. The allowlist is not a dependable network control for runner or session traffic. That job belongs to default-deny egress, which blocks everything not explicitly allowed, applied at your own network boundary.